A build engineer named Priya added a pipeline step that should hunt for bugs in a pull request before merge. Each job checks out her team's repository, and each one fails with `Error: Workspace not trusted`, since nobody is present to approve the folder.

The step uses `claude ultrareview`, the Claude Code subcommand that launches ultrareview, a research preview multi-agent review in a cloud sandbox. The fix is one flag:

```bash
claude ultrareview 1234 --trust-workspace
```

`--trust-workspace` trusts the current folder without asking, for that run only. It takes no value, so the PR number or base branch goes before it, and it requires Claude Code v2.1.309 or later. Priya should add it only where she trusts the checked-out code, because git and Claude Code can then run programs named in that folder's git configuration and project settings.